A developer upgrades an architecture firm's blueprint-notes reader, which sends PDFs to Claude, to the `anthropic` Python SDK 1.x. Several imports and type annotations now point at names that no longer work.

These are mechanical replacements in 1.x:

| 0.x name | 1.x replacement |
|---|---|
| `BetaBase64PDFBlockParam` | `BetaRequestDocumentBlockParam` |
| `READ_MAX_BYTES` | `DEFAULT_MAX_FILE_BYTES` |
| `Transport`, `AsyncTransport`, `ProxiesTypes` | names from `httpx2` |

The last row points to `httpx2`, the maintained fork of `httpx` that 1.x uses for its HTTP layer. A project that starts importing it for these annotations declares `httpx2>=2.0` as a dependency.

Searching for each old name locates the edits. Afterwards `python -m compileall -q <scope>` must pass, and a type checker such as `pyright` or `mypy`, run with 1.x installed, reports nearly every call site that was missed.